Two numbers disagree in the tokens that a language-school platform's OAuth server issues: the response says the token lasts ten minutes, while the expiry stamped inside the token is an hour away. The model proxy honors the stamp, and the developer of the homework-feedback agent wants the server to go by it too.

On a self-hosted Claude Managed Agents server with the `gateway` provider, the `oauth_exchange` supplier and a token exchange, `inference.credentials.exchange.expiry` (`CMA_INFERENCE__CREDENTIALS__EXCHANGE__EXPIRY`) says where the server reads the token's lifetime. The default, `expires_in`, means the earlier of the response's `expires_in` and the token's `exp` claim, which is ten minutes in this case. The other value, `jwt_exp`, means the `exp` claim alone.

```yaml
inference:
  credentials:
    exchange:
      expiry: jwt_exp
```

With that line, the server treats the token as valid for the hour that its `exp` claim states.